**What are the Go calls for creating, reading, editing and listing agents? I went looking for a `BetaAgent` return type and that's not what these give me.**

In Anthropic's Go SDK (anthropic-sdk-go), these beta methods are on `client.Beta.Agents`. Their params types start with `BetaAgent`, but the agent object itself is `anthropic.BetaManagedAgentsAgent`.

```go
created, err := client.Beta.Agents.New(ctx, newParams)                // anthropic.BetaAgentNewParams
fetched, err := client.Beta.Agents.Get(ctx, agentID, getParams)       // anthropic.BetaAgentGetParams
updated, err := client.Beta.Agents.Update(ctx, agentID, updateParams) // anthropic.BetaAgentUpdateParams
page, err := client.Beta.Agents.List(ctx, listParams)                 // anthropic.BetaAgentListParams
```

`New` sends POST /v1/agents, `Get` sends GET /v1/agents/{agent_id}, and `Update` sends POST /v1/agents/{agent_id}. All three return `*anthropic.BetaManagedAgentsAgent`. `List` sends GET /v1/agents and returns `*pagination.PageCursor[anthropic.BetaManagedAgentsAgent]`.